**Q: I only care about keeping my tokens between runs of the MCP Inspector container, not the server list. Could I mount just `secrets.json` from my host and skip the rest?**

That setup should be avoided. Bind-mounting the MCP Inspector's secrets file on its own has two problems: the Inspector doesn't recognize it as durable storage, and the file can't be replaced atomically.

Mount a volume on the whole `/home/node/.mcp-inspector` directory instead. It holds the server list, OAuth state and secrets:

```bash
docker run --rm -p 127.0.0.1:6274:6274 \
  -v mcp-inspector-data:/home/node/.mcp-inspector \
  ghcr.io/modelcontextprotocol/inspector
```

Secrets then go to `secrets.json` on the volume, with mode `0600`, and survive a restart. Without a key the file is plaintext, so supply one as a file with `MCP_INSPECTOR_SECRET_KEY_FILE`.